To make styles change at set viewport widths without writing the media queries, a developer can put responsive classes directly in the markup. Names like `lg:flex-row` and `col-md-6` trigger styles at predefined breakpoints, and a container holding cards can be opened with a single line:

```html
<div class="grid grid-cols-1 lg:grid-cols-3 gap-4">
```

Class systems of this kind come from CSS frameworks such as Bootstrap and Tailwind, which Anthropic's October 10, 2025 article "Build responsive web layouts" discusses as one common way to build responsive pages.